Samuel, a data analyst who maintains his team's automation, has three buttons to add to an admin page. One should kick off something that the team rolled out on the Claude API right away, one should put it on hold during maintenance, and one should lift the hold.

In the Claude API beta, each button corresponds to an action on a deployment. All three are `POST` requests to a subpath of the deployment, and `{deployment_id}` is that deployment's ID:

```
POST /v1/deployments/{deployment_id}/run       Run Deployment Now
POST /v1/deployments/{deployment_id}/pause     Pause Deployment
POST /v1/deployments/{deployment_id}/unpause   Unpause Deployment
```

The first request, named Run Deployment Now, runs the deployment immediately. The second pauses it. The third reverses the pause, and Samuel is careful to spell its final segment exactly as `/unpause`. Since only the last segment changes, he writes one helper function that takes the ID and the action name.